Reverting an automatic raise on a Claude Enterprise member's spend limit can mean removing that limit so an inherited one applies again, instead of restoring an earlier number. In the beta Anthropic Terraform provider, the variant for this outcome has an empty nested schema, with no attributes listed, whereas the `amount` variant records the member's previous per-user amount. The empty variant is `auto_raise.reverts_to.inherited`, part of the `anthropic_beta_spend_limit` resource.